**We haven't settled on Azure hosting or Anthropic hosting for Microsoft Foundry. Which Claude models let us use adaptive thinking either way?**

Seven models are listed under both Microsoft Foundry (hosted on Azure) and Microsoft Foundry (hosted on Anthropic), through the Messages API:

* Claude Opus 5.5, Claude Opus 5, and Claude Opus 4.8
* Claude Sonnet 5.6, Claude Sonnet 5.5, and Claude Sonnet 5
* Claude Haiku 5.5

These seven make up the entire Azure-hosted list, while the Anthropic-hosted list has 17 models in total. Adaptive thinking is the feature in which Claude determines for each request whether to think and for how long, with no token budget set by you.